Every two weeks, an agile coach sets up the same kind of retrospective board, and each time she explains the layout again from the beginning. She has one board that came out well and would like to turn that way of working into something repeatable.

The `creating-lucid-skills` skill, part of the Lucid plugin for Claude, fits this need. It creates or improves a reusable workflow skill for Lucidchart or Lucidspark. It can start from any of three inputs: a task description, an example board or existing instructions. Its description says to use it in cases such as someone asking to write a Lucid skill.

The coach can offer her good board as the example and ask Claude to write a Lucid skill from it. If she already had written instructions, the same skill could improve those.